**Q: Zero search results, every single query. Claude Managed Agents, `web_search` is enabled, environment networking is `limited`, and I never filled in `allowed_hosts`. Related?**

Yes, that explains it. Under `limited` networking, the environment's `allowed_hosts` list governs the web tools as well as the sandbox. When it lists no hosts, `web_search` returns no search result and `web_fetch` returns no page. Once hosts are listed, the two tools treat everything else differently: `web_fetch` gives the agent an error result for a URL whose host `allowed_hosts` does not match, while `web_search` leaves results from such hosts out. Add the sites the job needs to `allowed_hosts`, and keep in mind that each host you add there is also open to the sandbox.